`code_execution_20250825` is a `type` value for the Claude API's code execution tool, which lets Claude run Bash commands and work with files in a sandboxed container. The tool definition has two fixed fields and needs no additional parameters:

```json
{
  "type": "code_execution_20250825",
  "name": "code_execution"
}
```

The `type` field chooses the tool version. The `name` field has to be `code_execution`.